Reviewing a pull request for next week's upgrade, a lead engineer at a sports-statistics site notices that nobody touched the sandbox configuration. The site's match-recap agent sends outbound traffic through a gateway, and the cluster has kept its original object names since the first install.

On self-hosted Claude Managed Agents first installed on Kubernetes at 0.15.0 or earlier, that omission breaks the upgrade. Any sandbox values file with `egress.mode: gateway` has to name the server's two Services; otherwise `helm upgrade` fails. Since the server values file has `earlierNames: true`, the setting that retains the `cma-onprem` names, the pull request needs this in each such sandbox values file:

```yaml
egress:
  gateway:
    serverService: cma-onprem
    serverEgressService: cma-onprem-egress
```

A deployment with `earlierNames: false` would use `cma-server` and `cma-server-egress` in those two fields.